The example `requireScopes` middleware in the Zoom plugin's Authorization Patterns reference has three error responses. With no access token it returns 401 and error `unauthorized`. When the token lookup fails with a 401, it returns 401 and error `invalid_token`, with the message "Token is invalid or expired". When scopes are missing it returns 403 as shown below. Any other error is passed to `next(error)`.

```javascript
return res.status(403).json({
  error: 'insufficient_scope',
  message: 'Token missing required scopes',
  required_scopes: requiredScopes,
  missing_scopes: missingScopes,
  your_scopes: tokenScopes
});
```